**`sshHostProgramsPreinstalled` and the exact-version rule**

`sshHostProgramsPreinstalled`, when `true` on a device, makes Claude Desktop on 3P accept only the Claude Code version that it passed to a corporate launcher, with none of the patch-release margin that a launcher on an SSH host can otherwise get for its own copy. Three other cases have the same effect: a launcher on the device itself, a device that gets its configuration from the Enterprise Admin Console, and a device that runs a Claude Desktop version before 18.35363.0.